**Q: I allowed `https://*.example.com/*` and denied `https://staging.example.com/*` in Claude Code. I thought that shut off staging entirely, but an MCP server on port 8443 connected. Why?**

Your deny entry covers port 443 only. A URL pattern with a fully written hostname and no port matches just the scheme's default port, while a hostname containing `*` matches every port.

So `https://staging.example.com/api` matches both lists and is blocked, since the denylist takes precedence. `https://staging.example.com:8443/api` matches the wildcard allow entry, has no denylist match on that port, and is allowed.

To block `https` servers on that host on all ports, use this entry in `deniedMcpServers`:

```json
{ "serverUrl": "https://staging.example.com:*/*" }
```

The pattern `*://staging.example.com:*/*` blocks the host over any scheme as well.